On the playout server of a community radio station nothing new may be installed, so the volunteer developer has only a shell and a command-line HTTP tool for starting the playlist agent. His first attempt sends just the secret key.

Claude Managed Agents (beta) can be called over plain HTTP, because its REST endpoints are what the SDKs drive. A call to an endpoint such as agents or sessions requires three things: an API key, an `anthropic-version` header and an `anthropic-beta` header.

```
x-api-key: <key>
anthropic-version: 2026-10-21
anthropic-beta: managed-agents-2026-04-01
```

The first line can be replaced by `Authorization: Bearer <key>`. The date `2026-10-21` is one example of a version value; the requirement is that the header is present. If the script later calls memory store endpoints, those take `agent-memory-2026-07-22` in place of the beta value above.